**`POST /v1/messages/batches` (Claude API)**

`POST /v1/messages/batches` is the Claude API endpoint titled Create a Message Batch. It sends a batch of Message creation requests, and that batch is called a Message Batch. A single Message, by comparison, is created with `POST /v1/messages`, which takes a structured list of input messages and has the model generate the next message in the conversation.

```
POST /v1/messages/batches
```